The **Linked** status returns to a customer's user profile, now through the other Claude organization, at the end of an organization move in Linked billing (Claude Platform OAuth, beta). After the approval, store the new `connection_id` in place of the earlier one, and store the new OAuth tokens if you use them. One thing doesn't make the move: the spend cap that the first organization had for your app doesn't carry over to the second.